**Inline tool definitions and the prompt cache**

An inline tool definition is a `tool_addition` block that carries a full tool definition inside an appended `role: "system"` message. It is a Claude Messages API beta (header `inline-tools-2026-09-15`) for models that support mid-conversation system messages, including `claude-opus-5-6`. Because the message is appended, the `tools` array and all earlier messages stay exactly as sent. The prompt cache still hits, and the appended message is the only new input processed. One exception applies: when `tools` has no non-deferred tool, meaning none declared without `defer_loading: true`, the first tool defined by value costs a full cache miss.